**What happens to SEP-2571 and SEP-2532 now that MCP has a Filesystems Working Group? Will both be adopted as written?**

Adoption as written isn't promised. One success criterion of the Model Context Protocol (MCP) Filesystems Working Group is that each proposal in this space gets resolved. SEP-2571, Resource Submission for Agent Coordination, proposes `resources/create` and `resources/delete`. SEP-2532, Resource Streaming for Binary Content Delivery, proposes `resources/stream`. Both were open when the charter, last changed on 2026-10-27, was written. Each should reach one of three outcomes: folded into the group's work, superseded, or explicitly scoped out.